An aquarium supply store gives its Claude support chatbot the care sheets for every product it sells. During review, the developer reads a confident answer about how often to replace a filter cartridge and cannot find that interval in any sheet. The current fix is spot-reading chats by hand each Friday.

A statement with no basis in the supplied material is a hallucination. To reduce hallucination in a support chatbot, Anthropic's customer support agent guide recommends implementing fact-checking mechanisms and citations, both of which ground responses in the information provided to the bot. Here, the care sheets are the provided information that answers should cite and be checked against. A citations recipe is available in the Claude cookbook at https://platform.claude.com/cookbook/misc-using-citations.